**We're about to launch a long-running agent. What habits keep its memory from hitting the ceiling?**

The ceiling is 10,000 memories per memory store in Claude Managed Agents (beta). Four practices help you stay well under it and recover if you get there:

1. Keep stores small and focused, such as one per user, one for shared domain knowledge and one for project context.
2. Condense or prune before a store fills. Delete stale memories, or run a dreaming session, which consolidates fragmented content into a new output store.
3. When a store outgrows its useful scope, attach a fresh one for new content and attach the old one as `read_only`.
4. Grant `read_write` only to sessions that actually add memories, so growth is easier to trace.

At the limit, new memories fail to write while existing ones remain readable and editable.